**Live preview of typed text in a streamed browser session**

*I want my UI to show the text Claude is about to type into a web form, character by character. I'm streaming Messages API responses with `browser_toolset_20260801`. Can the fine-grained streaming header give me that?*

No. Claude's browser use tool supports whole-input streaming only. For every member tool (the individual actions in the toolset, such as `type`, `navigate` or `left_click`), the `input` reaches you as a single, complete `input_json_delta` event, so there are no partial arguments to display. Sending the `fine-grained-tool-streaming-2025-05-14` beta header doesn't change this: the API rejects a request that combines it with the browser toolset and returns an `invalid_request_error`. Update your UI when that one delta lands, because it already holds the call's full input.